"What should I say to make it keep going?" asks a developer building a grant-finder for small theaters. Claude searches the web for funding programs and sometimes halts in the middle, so she has drafted a polite follow-up line to send on the user's behalf.

The Claude API needs no such line. When a server-side tool such as web search reaches the server loop's iteration limit, the response has `stop_reason: "pause_turn"`. Do not add a user message like "Continue." when resuming it. The API detects the trailing `server_tool_use` block in the paused assistant message and knows to resume automatically.

Her Python code only has to put the paused response back, unchanged, as the last message and send the request again:

```python
messages.append({"role": "assistant", "content": response.content})
# no user message here; send the request again
```